**Is `onRenderedAppOpened` the event I should wait for before drawing in a Zoom camera app?**

Yes. In the Zoom Apps SDK, `onRenderedAppOpened` fires when the Layers rendering context is ready. The Zoom plugin's Layers API reference (anthropics/knowledge-work-plugins) calls it the best signal that CEF, the Chromium Embedded Framework that powers camera mode, has been initialized. Camera mode is the Layers mode that overlays content on the user's own camera feed. After the event fires, calling `drawParticipant`, `drawImage` and `drawWebView` is safe.

```javascript
zoomSdk.addEventListener('onRenderedAppOpened', () => {
  // Safe to call drawParticipant, drawImage, drawWebView
});
```